**Keeping a validation script working when new codes appear**

A script that checks plugin marketplaces through the Claude Enterprise Plugins API may meet a code it has never seen, because the set of report codes can grow. The script can still act on it by looking at where the code was placed. A plugin whose unknown code sits on a warning gave validation no reason to skip it. One whose code sits on an entry of `plugin_errors` would be skipped. If the unknown value fills `manifest_error_code`, validation of the content was not possible.